**Question:** Bug report, maybe? `ant profile set workspace_id` updated my profile, yet the Claude `ant` CLI still sees only resources from my previous workspace. Isn't that setting what decides where requests land?

**Answer:** That's expected behavior. A token from an interactive sign-in is scoped to the workspace it was issued for, so the CLI can only see resources belonging to that workspace. Setting `workspace_id` with `ant profile set` records the target workspace in the profile config, and it does not rebind credentials that were already issued. You need a freshly minted token, which means signing in again under the same profile:

```bash
ant auth login --profile other-ws
```

Replace `other-ws` with the profile you edited. Then run `ant auth status`, which prints the workspace the active token is scoped to.